A photo-editing agent on Claude Opus 5.6 should be able to export files only on the turn where the user clicks Finish. The developer puts a `tool_addition` block in a system message marked `clear_at: "next_user_message"`, hoping the tool vanishes afterwards. The Messages API returns a 400 error:

```text
messages.3: a turn-scoped system message supports text blocks only (clear_at: 'next_user_message')
```

Turn-scoped system messages (beta header `mid-conversation-system-clear-at-2026-08-21`) reach the model for one turn, and their `content` must be a string or `text` blocks. Both `tool_addition` and `tool_removal` are rejected there, so a tool change cannot expire automatically.

Send the `tool_addition` block in a separate `role: "system"` message with no `clear_at`. To withdraw the export tool later, append another such message carrying `tool_removal`. Mid-conversation tool changes are themselves in beta. A one-turn text note about exporting can still travel in its own turn-scoped message.